A junior engineer wants to see what happens when a long agent chat gets shrunk before she relies on it. The technique is compaction, and it has three steps: render the conversation to text, ask the model to summarize it, and replace the old messages with that summary. The Claude Cookbook (March 20, 2026) illustrated it with a Python sample, `demo_compact`, which returns a fresh message list containing only the summary:

```python
def demo_compact(client, messages: list[dict], model: str) -> list[dict]:
    lines: list[str] = []
    for msg in messages:
        role = msg["role"]
        content = msg.get("content", "")
        if isinstance(content, str):
            lines.append(f"[{role}] {content}")
        elif isinstance(content, list):
            for block in content:
                bt = block.get("type", "?")
                if bt == "text":
                    lines.append(f"[{role}] {block['text']}")
                elif bt == "tool_use":
                    lines.append(f"[{role}→tool] {block['name']}({block.get('input', {})})")
                elif bt == "tool_result":
                    body = block.get("content", "")
                    body = body if isinstance(body, str) else json.dumps(body)
                    lines.append(f"[tool_result] {body[:200]}{'…' if len(body) > 200 else ''}")
    transcript = "\n".join(lines)
    resp = client.messages.create(
        model=model,
        max_tokens=1024,
        messages=[
            {
                "role": "user",
                "content": (
                    "Summarize the following agent transcript, preserving key "
                    "decisions, facts learned, and open threads. Be concise.\n\n"
                    f"<transcript>\n{transcript}\n</transcript>"
                ),
            }
        ],
    )
    summary = resp.content[0].text
    return [{"role": "user", "content": f"[conversation summary]\n{summary}"}]
```

This is a minimal illustration. The Claude API's robust first-party version adds automatic triggering at a token threshold, a typed content block and correct tool-use pairing.